**What web search adds to Claude**

Web search, introduced for Claude on March 20, 2025 and used at launch with Claude 3.7 Sonnet, gives Claude access to the latest events and information. Anthropic says this access boosts Claude's accuracy on tasks that benefit from the most recent data. The accuracy claim is Anthropic's own, and it is tied to that kind of task, where recent data makes a difference to the answer.